For one afternoon of refactoring, Hannah wants Claude Code to run a tool without prompting her. Her usual workaround is to edit `settings.json` and revert it in the evening, which she sometimes forgets to do.

The command-line flag `--allowedTools` fits better. It is the per-session counterpart of the `permissions.allow` setting and adds allow rules, meaning tool uses approved without asking, for that one session.

The flag can't lift a block. When a deny rule in any settings file (user, project, local or managed) names a tool, that tool stays blocked. If her project's `.claude/settings.json` contains the rule below, `--allowedTools` won't let Claude read `.env`:

```json
{
  "permissions": {
    "deny": ["Read(./.env)"]
  }
}
```